**Monitor (Claude Tag term)**

A monitor, in Claude Tag's use case for watching monitors and alerts, is an automated check that lives in a tool like Datadog or PagerDuty. It fires an alert when a metric crosses a threshold. Claude Tag, which takes its prompts as Slack messages mentioning `@Claude`, helps operations and on-call teams with monitors by checking the related dashboards or investigating the alerts as they arrive.